**Setting up an outbound proxy rule for traffic to the Claude Skills API. Should I allow `PUT` and `PATCH` for updates, or which verbs does it use?**

Allow `POST`, `GET` and `DELETE`. The eight operations of the Claude Platform Skills API use those three HTTP methods:

- `POST` covers the two create operations, Create Skill (`/v1/skills`) and Create Version (`/v1/skills/{id}/versions`).
- `GET` covers the four list and get operations: List Skills, Get Skill, List Versions and Get Version.
- `DELETE` covers the two delete operations, Delete Skill (`/v1/skills/{id}`) and Delete Version (`/v1/skills/{id}/versions/{version}`).

None of the eight uses `PUT` or `PATCH`. Publishing a new version of an existing skill is a `POST` to that skill's versions path.